Results look erratic at an electric vehicle charging network. Its developer has Claude sorting driver messages through the Claude API, yet reports of a dead charger land sometimes in "Station" and sometimes in "Service." Asked to explain the difference between those two labels, three support agents give three answers.

The labels are the place to look. Accurate ticket classification with Claude depends on a well-defined list of user intent categories, the labels that name what a customer is trying to accomplish. Claude's ability to route tickets effectively is directly proportional to how well-defined the system's categories are.

The fix is to sharpen the list with the support team. "Station" might become a technical issue category for broken hardware and software bugs, while "Service" becomes a service request category for things such as maintenance scheduling, each with a definition that the agents agree on.